**Q: Why does a report spec in Anthropic's Small Business plugin spell out the arithmetic? Anyone running a business knows what "labor percent" is.**

The plugin's report-builder skill takes the view that "labor percent" means nothing on its own, while "payroll expense divided by net revenue" can be checked. For that reason, one of its rules for report specs, the saved definitions of reports, is "Formulas are written out, not implied."

The skill's own weekly example shows the gap in the label. The denominator for labor needed a question to the owner, and the spec's notes record that labor is measured against revenue, not total costs. The metric line then states the calculation in full:

```
Labor percent  =  payroll expense / net revenue          [QuickBooks]
```